An IT administrator at a logistics company, Grace, has been asked to give the dispatch planning group a single monthly allowance for Claude. She has no clear idea what number to start from and does not want to guess.

When a Claude pooled budget is set up, setup suggests an amount based on the group's recent usage. A pooled budget is one monthly amount shared by a whole group, available on usage-based Enterprise plans and on Standard or Premium seat plans with usage credits enabled. For Grace, the suggested figure comes from how much the dispatch planners have recently used Claude, so she has a starting number drawn from their actual activity when she sets the group's shared amount.